A small business owner budgeting time for AI training can set aside roughly three and a half hours (3.5 hr) and expect a single quiz along the way. At the end, a completion badge marks the accomplishment. Those figures describe the Claude Academy course that teaches owners and staff to collaborate with AI, titled "AI Fluency for small businesses."